**Decision guide: which Claude feature fits each stage of a contract review**

An in-house legal team has several Claude features to choose from. Two of them are skills in the Legal plugin, a package of prewritten skills for contract review, NDA triage, and compliance workflows. A skill teaches Claude to perform one task in a set way. Once the plugin is added, any chat can run its skills through / plus the skill's name.

**An NDA has arrived and the question is how much attention it needs.** Run `/triage-nda`. It rapidly sorts the NDA into one of three classes: GREEN for likely standard, YELLOW for counsel review, and RED for full legal review.

**A contract has to be measured against the organization's negotiation playbook.** Run `/review-contract`. This skill flags deviations, generates redlines, and provides business impact analysis.

**The plugin's steps differ from how the team works.** Customize the Legal plugin so that its skills follow the team's own process.

**The deal owner needs to read the review and ask questions.** Use Claude Docs, which lets you share the review and edit it with colleagues directly in Claude. Nobody else can open the doc until you share it.

**The findings are agreed and edits must go back to the counterparty.** Open their draft in Word and use Claude for Word, which operates on the open document. With tracked changes mode on, every edit it makes becomes a revision, and you accept or reject each one in Word's native review pane.

A typical order for one NDA puts the review doc before the redline, since the edits in Word should reflect findings you have already accepted.